Claude Opus 4, addressed in Claude API requests as `claude-opus-4-20250514`, reached retirement on June 15, 2026. From that date the Claude API answered every request to the model with an error. Anthropic recommended Claude Opus 4.8 as the upgrade for workloads that had depended on it. Researchers had a separate route: they could request ongoing access to Claude Opus 4 through the External Researcher Access Program.